When the endpoint URL or the inference profile already fixes the region where Claude runs, a request parameter for geography has nothing to decide. That is the situation on Claude Models on Google Cloud (Google managed) and on Amazon Bedrock. A team moving a workload there from the first-party Claude API selects its region through the endpoint or profile, because the `inference_geo` parameter it may have used on the Claude API is not applicable on either platform.